**Annotating an effort argument in a wrapper library**

Oksana maintains a small library that wraps the Claude Agent SDK for Python for her company's data team. One of her functions accepts the effort setting, and she had copied the allowed strings into a hand-written `Literal` that she had to keep in sync herself.

The SDK supplies that type. Version 0.2.82 added `EffortLevel`, a public type alias for Claude's effort string levels: `"low"`, `"medium"`, `"high"`, `"max"` and `"xhigh"`. It was exported from the package root, making it available for downstream SDK wrappers and type annotations.

```python
from claude_agent_sdk import ClaudeAgentOptions, EffortLevel

def make_options(effort: EffortLevel) -> ClaudeAgentOptions:
    return ClaudeAgentOptions(effort=effort)
```

Oksana removed her private copy and set her library to require version 0.2.82 or later, the release in which the alias appeared.